# Code review: a Python PreToolUse hook for Claude Code

A teammate submits this Claude Code `PreToolUse` command hook, which examines a tool call before it is processed. It classifies file edits and MCP tool calls.

```python
import json, os, re, sys

event = json.load(sys.stdin)
path = os.path.expanduser(event["tool_input"].get("file_path", ""))
touches_src = bool(re.search(r"^src/", path))
trusted_mcp = event["tool_name"].startswith("mcp__tracker__")
```

**Comment 1: `expanduser` is redundant.** For `Write`, `Edit` and `Read`, Claude Code expands `~` and relative paths before hooks run. The hook always sees an absolute `file_path`, and those alternative spellings cannot slip past a path check.

**Comment 2: the `^` anchor is wrong.** An absolute path does not begin with `src/`. Match the segment `/src/` instead.

**Comment 3: Windows paths will not match.** There the value arrives with backslashes, written in JSON as `"C:\\project\\src\\index.ts"`, even under Git Bash where `$PWD` resembles `/c/project`. A forward-slash comparison never succeeds on it, and the call proceeds as if there were nothing to block. Normalize first. A Bash script file would use `FILE_PATH="${FILE_PATH//\\//}"` for the same purpose.

**Comment 4: the tool-name prefix is the wrong basis for trust.** Trust decisions belong on `mcp_server.source`, which says where the server's definition came from, and not on `mcp_server.name` or the `mcp__<server>__` prefix. The `mcp_server` object requires Claude Code v2.1.274 or later. `McpServerProvenance` in the Agent SDK reference enumerates the `source` values and explains how to treat an unrecognized one.

Revised version, for a team that chooses to trust only `user`-scoped servers:

```python
import json, sys

event = json.load(sys.stdin)
file_path = event["tool_input"].get("file_path", "")
touches_src = "/src/" in file_path.replace("\\", "/")
trusted_mcp = event.get("mcp_server", {}).get("source") == "user"
```